**Cloudflare as a sandbox provider for Claude Managed Agents**

Cloudflare is one of the supported providers for self-hosted sandboxes in Claude Managed Agents. As Anthropic described it on May 19, 2026, Cloudflare runs sandboxes at scale using microVMs and lighter-weight isolates. Customers control outbound network requests in three ways: zero-trust secrets injection, customizable proxies that audit, reroute or modify egress (outgoing traffic), and the ability to connect to internal services over Cloudflare's network.